**We're launching a new feature and I need a privacy assessment that looks like the ones my team already writes. Can the Privacy Legal plugin match our format?**

Its listing on the Claude marketplace says that it can. The `pia-generation` component of Privacy Legal generates a Privacy Impact Assessment (PIA) in house format, using the structure learned from your seed PIA. The plugin's first-run step, `cold-start-interview`, takes a reference PIA as one of its inputs. A new feature is one of three subjects that the listing names for `pia-generation`, and the other two are a new product and a new processing activity. The component is meant for requests such as "write a PIA".